A week of prototype traffic sent on Monday through Friday can't be discounted later if the paperwork is only accepted the following Monday. That rule governs private offers on Claude Platform on AWS, where usage incurred before acceptance is never eligible for a retroactive discount. For a company whose current private offer is for Amazon Bedrock, the step that ensures correct discounts is a conversation with its Anthropic or AWS account representative, held ahead of any work on the platform.